Spend limits in the Claude Console is the page that shows the monthly cost ceiling for an organization's Claude API usage. Its address is `https://platform.claude.com/spending/spend-limits`. A spend limit is the maximum monthly cost for API usage, and it comes with the organization's usage tier. Per-minute request and token caps are rate limits, which have their own Console page.